**Exercises with solutions: writing custom IAM statements for Claude Platform on AWS**

Every action uses the `aws-external-anthropic:` prefix. The workspace in question is `wrkspc_01AbCdEf23GhIj` in `us-west-2`.

**Exercise 1.** A ticket classifier authenticates with SigV4 and makes synchronous calls in this one workspace. Write its least-privilege statement.

```json
{
  "Effect": "Allow",
  "Action": [
    "aws-external-anthropic:CreateInference",
    "aws-external-anthropic:CountTokens",
    "aws-external-anthropic:GetModel",
    "aws-external-anthropic:ListModels",
    "aws-external-anthropic:GetWorkspace"
  ],
  "Resource": "arn:aws:aws-external-anthropic:us-west-2:123456789012:workspace/wrkspc_01AbCdEf23GhIj"
}
```

**Exercise 2.** The classifier now enumerates workspaces and authenticates with an API key. What changes?

*Solution.* Neither need fits under the workspace ARN. Add an `Allow` for `ListWorkspaces`, which is account-scoped, and an `Allow` for `CallWithBearerToken`, both with `Resource: "*"`.

**Exercise 3.** A different role must never call a model, whatever else it is allowed. A colleague proposes denying `CreateInference`. Is that sufficient?

*Solution.* No. Batches are authorized by `CreateBatchInference`, an independent action, and denying only that one leaves synchronous calls open. List both:

```json
{
  "Effect": "Deny",
  "Action": [
    "aws-external-anthropic:CreateInference",
    "aws-external-anthropic:CreateBatchInference"
  ],
  "Resource": "*"
}
```

**Exercise 4.** A third role has `aws-external-anthropic:*` on the workspace ARN alone, which filters out the encryption key actions. Can it still affect the workspace's key or telemetry?

*Solution.* Yes, in two ways. `UpdateWorkspace` lets it attach an already-registered encryption key to its own workspace. Given a telemetry destination's ID, it can join its workspace to that destination or detach it.